**Why a Claude Code session can't exit plan mode by itself**

A Claude Code session that stays in plan mode, the mode where it reads and plans, may be missing its `ExitPlanMode` tool. That tool, `EnterPlanMode`, and `AskUserQuestion` are all withheld when Claude Code is told to deny calls instead of waiting for answers. Agent team teammates retain the two plan tools. The setting responsible is `permissions.denyInsteadOfPrompting`, available in v2.1.319 and later.